**Mid-response prompting in the Text Completions API and the Messages API**

Mid-response prompting means supplying the beginning of Claude's reply so that the model continues from it. The Claude documentation that served as the knowledge base for the Claude Cookbook guide "Retrieval augmented generation" (July 2, 2024), written for older models, described a different mechanism for each API. With the Text Completions API, a developer pre-filled part of the response in the prompt. With the Messages API, Claude continued a response when the last message had the assistant role.